The sweep report template of the policy-monitor skill (ai-governance-legal plugin, anthropics/claude-for-legal) carries a privilege warning near the top. The sweep is derived from AI Impact Assessments (AIAs), triage results and vendor AI reviews that carry the plugin's privilege/confidentiality marking, and it inherits that status. The warning continues: "Distribute deliberately — forwarding gap findings outside the privilege circle can waive privilege on the underlying assessments."